**One EKS service account or the whole namespace?**

To admit a single Kubernetes service account on EKS to the Claude API, give its Workload Identity Federation rule the full subject, such as `system:serviceaccount:inference:inference-worker`, with no wildcard. Widening is justified only if every service account in the namespace ought to act as the same Anthropic service account. For that case, a value like `system:serviceaccount:inference:*` works, because the final `*` makes the rule's `subject_prefix` match by prefix.